**Q: I summarize long Claude conversations in a side call with its own "you are a summarizer" system prompt and no tools. It never hits the main conversation's cache. I figured the shared history would be enough?**

Shared history alone doesn't produce a hit. A fork is a separate Claude API call spun off for side work such as summarization, compaction or a sub-agent. Caching matches the prefix, `tools` and `system` render before `messages`, and caches are tied to a model. Any difference in the fork's `system`, `tools` or `model` therefore misses the parent's cache completely.

Copy those three from the parent request verbatim. Put whatever is specific to the fork, such as the instruction to summarize, at the end of the prompt.